**Waiting on the brewery lab**

A brewery's quality assistant sends a sample to a lab instrument through an async tool on the Claude Messages API. Claude responds by calling the wait tool, which waits on a running call, and the conversation sits idle. When the reading comes back, the large cached prompt of recipes is gone.

A wait that outlasts the prompt cache's lifetime loses the cache. To keep it, the app sends the previous request again with `max_tokens: 0` before the cache expires. The previous request means the one that Claude answered with the wait call, so the app stores that request body and schedules the resend ahead of the expiry.

Some requests can't use `max_tokens: 0`. They are listed under pre-warming the cache, and the developer checks the brewery's request against that list first.